Whenever a login renewal returns anything other than success, a ferry-timetable app logs the commuter out. A brief 503 sends people back to the login screen.

Signing in with Claude, which is in beta, has a retry rule for refreshes, the token requests with `grant_type` set to `refresh_token`. After no response, a 429, or a 5xx, the app retries with the same `refresh_token`. If a `retry-after` header is present, it waits at least that long first.

The retry can end in two ways. It may succeed and return a new `refresh_token`, which replaces the stored one. Or the earlier request may have completed without the app seeing the result, in which case the retry returns `invalid_grant`. That error is the point at which the ferry app signs the commuter in again.